**Q: We track production work orders only in the MES, none in the ERP. Won't every MES row show up as unmatched when Claude consolidates the data?**

Not if your plant profile says so. Where the profile's `### ERP scope` marks production work orders as **MES only**, the data-consolidate skill in Claude for Manufacturing has Claude take work order identity from the MES export instead of the ERP, and mention that once. The skill explicitly forbids reporting every MES row as unmatched against an ERP that holds no work orders, so the report is not filled with those rows as mismatches.